**Q: I copied `mcpServers` and `allowedTools` from a TypeScript sample into my Python Claude Agent SDK script. Are those the right names? And how do I get the final answer out?**

Python uses snake_case names on `ClaudeAgentOptions`: `mcp_servers` and `allowed_tools`. This connects to the Claude Code documentation server, an HTTP Model Context Protocol (MCP) server:

```python
import asyncio
from claude_agent_sdk import query, ClaudeAgentOptions, ResultMessage


async def main():
    options = ClaudeAgentOptions(
        mcp_servers={
            "claude-code-docs": {
                "type": "http",
                "url": "https://code.claude.com/docs/mcp",
            }
        },
        allowed_tools=["mcp__claude-code-docs__*"],
    )

    async for message in query(
        prompt="Use the docs MCP server to explain what hooks are in Claude Code",
        options=options,
    ):
        if isinstance(message, ResultMessage) and message.subtype == "success":
            print(message.result)


asyncio.run(main())
```

To get the answer, iterate over `query()` with `async for`, check for a `ResultMessage` whose `subtype` is `"success"`, and read its `result`.